**Starting cloud work with no codebase**

Priyanka, a data analyst, wants to try out a throwaway script in a Claude Code cloud session. She has no project for it, so she has been keeping an empty repository called `scratch` purely to have something to select when a session starts.

She can retire that workaround. Claude Code 2.1.318 (November 4, 2026) added a No repository option for cloud sessions, which lets a session start without picking a repository.

One condition applies: the release described the option for cloud sessions on an Anthropic-hosted environment. Priyanka therefore starts her cloud session on an Anthropic-hosted environment and chooses No repository instead of selecting `scratch`. Work that needs an existing codebase still starts with a repository picked, while one-off experiments like hers can skip that step.